A general counsel at a biotech startup has a folder mixing business emails with messages from outside lawyers. She hopes that building a timeline will also settle which items are protected from disclosure.

Deciding privilege status is something the /chronology skill does not do for the user. In the litigation-legal plugin of Anthropic's GitHub repository anthropics/claude-for-legal, the skill's Step 0 gate forces the user to choose a privilege posture, which the chronology header records as A-cleared, B-mixed or C-aborted. Each entry then carries a `priv` flag, but that flag captures only a first-pass classification. Actual privilege determinations are counsel's call, as signalled by the `[SME VERIFY]` flags, which mark where counsel's judgment is needed. She picks the posture at the start and makes the final decision on each flagged entry herself.